**My eval script wraps each Claude API call in a catch-all handler and scores 0 on any exception. Isn't that the safe, conservative choice?**

No, it contaminates the headline score. An eval runner has to tell infrastructure failures apart from model failures, and there are six situations to check:

- The request timed out.
- An API or rate-limit error persisted after retries.
- The output could not be parsed.
- The response was cut off at `max_tokens`.
- A tool threw an exception.
- The grader, the component that scores the answer, failed itself.

Silently scoring any of these as 0 and mixing it in with real answers distorts the number. Defaulting to a pass distorts it too. Read the runner's code and trace how it handles each of the six before trusting the result.